# How to Redesign a Page with Webflow MCP While the Live Site Stays Untouched

Webflow MCP connects Claude to Webflow, a visual platform for websites. These steps use the controls described in the Webflow listing on the Claude marketplace.

1. **Know the limits already in place.** According to the listing, agents operate inside the roles and permissions that your Webflow workspace already has.

2. **Write Agent Instructions.** These are the directions you write to tell agents how your site should be built, and the listing says agents follow them.

3. **Point the agent at a page branch.** A page branch is a private copy of a page. The listing states that when the agent works on a branch, your live site stays untouched while the work goes on.

4. **Ask for the design work.** Claude can create responsive pages, build reusable components and manage variables, which in Webflow hold a site's colors, fonts and spacing.

5. **Check the record.** Every action an agent takes is recorded in the site activity log, according to the listing.

6. **Review before publishing.** Whatever the agent has built opens in Webflow's visual editor, where you look it over and adjust it before you publish. You can also open the editor at any earlier point if you want to take over by hand.